**Q: Where does the client secret for signing in with Claude come from, and is committing it to a private repo okay?**

A confidential client, the type for apps with a back end, gets its secret in the Claude Console. Open the app's **Client authentication** tab, click **Create client secret**, and follow the prompts. Copy the value right then, because the Console displays it only once.

Don't commit it, even to a private repository. The secret belongs on your back end and out of your source code. Public clients send no credential and skip this setup. Signing in with Claude is in beta, so parameters and behavior can change.